How far does a storage or encryption outage reach under Enterprise Frontier Safeguards (EFS, in beta) on Claude Models on Google Cloud (Google managed)? It reaches exactly the end customers who depend on the failed resource. If a platform's `us` bucket goes down, for instance, each end customer using that bucket feels it, while others do not. The reason is that end customers in one Google Cloud project share its bucket and key per region.